Kofi, a bootcamp student trimming his first Claude API project, is tempted to delete two lines from a Python tool function, the kind of plain function executed when Claude decides it needs extra information. He reasons that the case they guard against will almost never happen.

```python
def get_current_datetime(date_format="%Y-%m-%d %H:%M:%S"):
    if not date_format:
        raise ValueError("date_format cannot be empty")
    return datetime.now().strftime(date_format)
```

Kofi is right that this specific error is unlikely. The `if not date_format` check ensures that Claude can't pass an empty string as the date format, raising `ValueError("date_format cannot be empty")` if that happens. Its larger value is as a demonstration of a pattern: validate inputs and provide helpful error messages. Claude can see those messages and might retry with corrected parameters, so Kofi should carry the pattern into his other tool functions.